Product counsel at an app company is supporting a launch that lets users share their location. The team wants a written assessment that looks like the ones it already produces.

Claude for Legal's `privacy-legal` plugin generates a PIA (privacy impact assessment) for a named feature:

```
/privacy-legal:pia-generation "Location sharing feature"
```

The command first asks intake questions. It then produces the PIA in the team's house format, runs a policy diff, which checks the PIA for consistency with the policy, and ends with a conditions list. The house format comes from the seed PIA supplied at setup. Without one, the plugin uses a generic structure, and re-running setup with a reference PIA fixes that. The finished PIA is a draft for attorney review.